**My app always has to hit `get_weather` on this one screen, no exceptions. What do I add to my Python `messages.create` call?**

Add a `tool_choice` of type `tool` that names the function, and define that function in `tools`. This Anthropic Python SDK request forces the call on Claude Opus 5:

```python
client = anthropic.Anthropic()

response = client.messages.create(
    model="claude-opus-5",
    max_tokens=1024,
    tools=[{
        "name": "get_weather",
        "description": "Get the current weather in a given location",
        "input_schema": {
            "type": "object",
            "properties": {"location": {"type": "string"}},
            "required": ["location"],
        },
    }],
    tool_choice={"type": "tool", "name": "get_weather"},
    messages=[{"role": "user", "content": "What's the weather like in San Francisco?"}],
)
```

The model matters. Claude Fable 5.2 and 5.1, Mythos 5.2 and 5.1, Opus 5.6 and 5.5, and Sonnet 5.6 and 5.5 answer forced tool use with a 400 error. On models that accept it, adding manual extended thinking (`thinking: {type: "enabled"}`) returns an error too.